`/workflows` is a Claude Code command that shows each agent's token usage, and the user can stop an agent at any time. It is one of three commands for reviewing usage named in the June 30, 2026 article "Loop engineering: Getting started with loops," alongside `/usage` and `/goal` with no arguments.

```
/workflows
```